`kubectl delete secret` removes the stored setup token from a Helm install of the Claude Enterprise MCP tunnel stack:

```bash
kubectl -n mcp-tunnel delete secret tunnel-setup
```

Substitute your install's name for `mcp-tunnel` if it has a different one. Docker Compose installs skip the Secret and this command. The deletion doesn't revoke the token, which can still add or revoke a certificate authority on the tunnel. Revocation is a separate action that an Owner takes under **Setup tokens** on the tunnel's page.